A man who has just started selling meals on a delivery platform has left several dishes without pictures and isn't sure where things are in the seller app. On Grab, the Claude-powered Merchant AI Assistant covers both problems, according to Anthropic's case study. Under what the case study calls practical guidance, the Assistant detects missing menu photos and guides merchants step-by-step to add them. The merchant is the one who adds the photos, with the Assistant leading him through it. Under operational support, it provides guidance on navigating the GrabMerchant app and platform features, so he can ask how to find his way around. The Assistant is available around the clock, so he can get this help whenever he has time for it.